`anthropic.claude-fable-5-1` is the model ID of Claude Fable 5.1 on Amazon Bedrock's `bedrock-mantle` endpoint, and its first part shows the pattern that all IDs there follow. The leading `anthropic.` is the provider prefix, and it belongs to the `model` value itself. Claude Opus 4.8 is written the same way, as `anthropic.claude-opus-4-8`.

```json
{
  "model": "anthropic.claude-fable-5-1",
  "max_tokens": 1024,
  "messages": [{"role": "user", "content": "Hello, Claude"}]
}
```